**MCP extension lifecycle**

The extension lifecycle of the Model Context Protocol (MCP) places every extension at one of three stages: Experimental, Beta or Stable. An extension may later be promoted into the core specification. Its stage determines which changes are allowed, who approves them, and what implementers can expect. At each of the three stages, the approver of changes is the Extension Maintainer. SEP-3392: Extension Lifecycle holds the full details.